**Explicit breakpoints feel fiddly. Can't top-level automatic caching pick the spot for my warm-up call?**

For a `max_tokens: 0` pre-warm on the Claude API, it picks the wrong spot. A pre-warm request ends with a throwaway user message such as "warmup", and top-level automatic caching would key the cache to that placeholder. Prompt caching is a prefix match, and your real requests carry a different user message, so an entry keyed to the placeholder doesn't serve them.

Mark the last block shared with the real request yourself, either the system prompt or the tool definitions:

```json
"system": [
  {"type": "text", "text": "<large shared prompt>", "cache_control": {"type": "ephemeral"}}
]
```

Since tools render before the system prompt, a marker on the last system block caches both together.